Five tools appear under the Tools heading of one music-focused entry on the Claude marketplace: `download_asset`, `share_stack`, `prompt_to_stack`, `create_stack` and `describe_a_sound`. The entry is aimed at music creators who work with royalty-free samples, and it is the listing for Splice, whose Splice MCP Server provides these tools to Claude.